# Three policies, three treatments of Anthropic's identity

A customer who stores Sealed Safety Data in Amazon S3 through Enterprise Frontier Safeguards (EFS, in beta) deals with several AWS policies. Comparing three of them shows where Anthropic is named and where it isn't.

## The organization's resource control policy

A resource control policy (RCP) that denies AWS STS actions to outside principals has to name Anthropic by account ID:

```json
{
  "Sid": "EnforceOrgIdentities",
  "Effect": "Deny",
  "Principal": "*",
  "Action": ["sts:*", "s3:*", "kms:*"],
  "Resource": "*",
  "Condition": {
    "StringNotEqualsIfExists": {
      "aws:PrincipalOrgID": "o-exampleorgid",
      "aws:PrincipalAccount": "804820989669"
    },
    "BoolIfExists": { "aws:PrincipalIsAWSService": "false" }
  }
}
```

The new part is `aws:PrincipalAccount`. Where a statement already lists accounts under that key, the ID joins the list instead of getting a second line. The exemption is broad, since it covers every principal in Anthropic's account for each action and resource in the statement. A tighter exception should be enough, though Anthropic has seen **Test setup** pass only with the account-wide one. **Test setup** in the Claude Console verifies the edit and shows several failed checks if a policy still blocks Anthropic.

## The bucket policy

Here identity is handled by role name. The policy from the CloudFormation or Terraform setup file refuses any IAM role whose name starts with `anthropic-efs-`, except the roles of that particular setup. Customers keep the prefix out of their own role names and paths, including the role that deploys the file.

## The KMS key policy

The bucket's default encryption key has a policy that mentions neither Anthropic nor the roles. The customer's account administers this single-region, rotating key, which is distinct from any customer-managed key attached to a workspace.